An invoice-processing service already receives schema-shaped JSON from Claude. A developer adds source references so that reviewers can see where each amount came from, and every request immediately fails with a 400 error.

The cause is a conflict between two Claude API features. Structured outputs constrain the response to a JSON schema through `output_config.format`, or through the deprecated `output_format` parameter. Citations attach supporting passages to Claude's claims. The API rejects a request that includes either format parameter while citations are enabled on any user-provided `document` block or `search_result` block.

Citations have to be interleaved with the text output, and a strict JSON schema does not allow that. Each request must use one feature or the other. To keep the references, remove the format parameter, prompt Claude to answer with one "field: value" line per field and a citation for each, and build the record in application code.